Two values need to be ready before a Go program can create a runner that streams Claude's output and executes tool calls: a slice of tools typed `[]anthropic.BetaTool`, and request params typed `BetaMessageNewParams`. The params get wrapped in an `anthropic.BetaToolRunnerParams` together with a `MaxIterations` value such as 5. Tools go first and the wrapper goes second in the call to `client.Beta.Messages.NewToolRunnerStreaming`, a beta method of the Claude API Go SDK.

```go
runnerParams := anthropic.BetaToolRunnerParams{
    BetaMessageNewParams: params,
    MaxIterations:        5,
}
runner := client.Beta.Messages.NewToolRunnerStreaming(tools, runnerParams)
```